**Reference: what each idle means when a Claude Managed Agents session has workflow runs**

In Managed Agents (beta), an agent with dynamic workflows can start runs, and when a run ends the server sends the agent an *ending notice* that never appears as an event. A client therefore infers from `session.status_idle` events whether the agent has read it. The stop reason decides how much an idle proves.

| Idle | Evidence about the notice | Client action |
|---|---|---|
| `end_turn` | Not emitted until the agent has read the notice | Done, if no run is open |
| `requires_action` | None | Keep waiting |
| `budget_reached` | None | Keep waiting and handle the budget |
| `retries_exhausted` | None; it can precede or follow the reading | See below |

**`end_turn`.** The first such idle with no open run marks the end of the work. Check the open runs again at that moment, because the agent may have started another run during its turn on the notice.

**`budget_reached`.** If a run ends while the session is paused at its budget, the agent's turn on that notice is held until the client raises or removes the budget.

**`retries_exhausted`.** The agent gave up on an error. Should the session return to `running` by itself, the agent is handling a notice, so wait for the following idle. If it doesn't, the turn failed: send a `user.message` so the agent continues, or take each run's result from its `workflow_run.status_ended`.

**Idles the client caused.** An idle produced by your own request, such as an interrupt, is an exception. When a run has ended since the last idle that counted, skip this one and wait for the next; after an interrupt, only an idle following your next `user.message` or `user.define_outcome` counts. When no run has ended since then, treat it like any other idle.